**Q: My understanding is that the Clarivate CompuMark plugin for Claude only searches by the trademark's name. Is that correct?**

No, mark names are only one of the search options. According to its listing in the Claude marketplace, the Clarivate IPOne CompuMark Trademark MCP server offers flexible search options for six things: mark names, phonetic variations, applicants, classes, goods and services, and filing details. A search can therefore concern how a mark sounds, who applied for it, or which goods and services it covers, in addition to the name itself. The listing says that the server combines these options with "broad jurisdiction coverage," and it describes the server as working across global trademark registers.